**Our Claude product has a ticket classifier, a summarizer and an agent loop. I was planning one big benchmark with a single score for all of it. Good idea?**

No, build one eval per flow. An eval is a set of input examples, a way to run the app on each, and a way to grade each output, and your three features differ on both the inputs and the grading. A single app can easily have ten things worth evaluating, so a grand unified benchmark is the wrong goal. Ask yourself which use-case you need a number for first, say the classifier, and pin the eval to that. The summarizer and the agent loop each get their own eval.